**We kick off our Claude eval hill-climb from CI. Writing to `vN/` is enough to keep the history, right?**

It isn't, because a CI runner is ephemeral and its disk does not outlast it. Hill-climbing means repeatedly changing the app and re-running a fixed eval, and each round writes its record to a `vN/` directory: the patch in `change.patch`, the rationale in `change.md`, `results.jsonl`, `summary.json` and the transcripts under `traces/`. Keep writing those files as usual, then also copy each round's `vN/` to storage that survives the runner. The same step applies to any short-lived environment, such as a remote session. Make the copy round by round, as part of recording that round's results.